**Can't the Vercel webhook function just look up a session's existing sandbox by name or tag instead of needing a database?**

It can't. According to the Vercel self-hosted sandbox quickstart in anthropics/claude-quickstarts, Vercel Sandbox has no tag API and no get-by-name API. Reusing a sandbox from one webhook delivery to the next therefore needs state kept somewhere outside Vercel Sandbox. The quickstart keeps that state in a Vercel KV store, which is optional. When one is attached, the function records which sandbox belongs to which managed-agent session. When none is attached, each delivery of the `session.status_run_started` webhook creates a fresh sandbox.